# How to target MCP tools with Claude Code hooks

Claude Code hooks are actions that run automatically at points in a session. In tool events such as `PreToolUse`, tools from MCP servers show up as ordinary tools, and a hook's `matcher` selects them by name just as it selects built-in tools.

**1. Work out the tool name.** The pattern is `mcp__<server>__<tool>`. The Memory server's create entities tool is `mcp__memory__create_entities`, the Filesystem server's read file tool is `mcp__filesystem__read_file`, and the GitHub server's search tool is `mcp__github__search_repositories`.

**2. To cover a whole server, end the prefix with `.*`.** Write `mcp__memory__.*` or `mcp__brave-search__.*`. The suffix is mandatory. `mcp__memory` and `mcp__brave-search` consist only of exact-match characters, so Claude Code compares them as literal strings and they match no tool.

**3. To cover an operation across servers, put a wildcard in the server position.** `mcp__.*__write.*` selects every tool, from any server, whose name begins with `write`.

**4. For a server bundled in a plugin, use the scoped name.** These tools are named `mcp__plugin_<plugin-name>_<server-name>__<tool>`, and a matcher built on the bare server key never fires for them. If `my-plugin` bundles a server under the key `db`, its `query` tool is `mcp__plugin_my-plugin_db__query` and the whole server is matched by `mcp__plugin_my-plugin_db__.*`. A handler's `if` field takes the scoped name too.

**5. Combine the matcher groups.** This configuration logs memory server operations and validates MCP writes:

```json
{
  "hooks": {
    "PreToolUse": [
      {
        "matcher": "mcp__memory__.*",
        "hooks": [
          {
            "type": "command",
            "command": "echo 'Memory operation initiated' >> ~/mcp-operations.log"
          }
        ]
      },
      {
        "matcher": "mcp__.*__write.*",
        "hooks": [
          {
            "type": "command",
            "command": "/home/user/scripts/validate-mcp-write.py"
          }
        ]
      }
    ]
  }
}
```